The file `change.patch` feeds the diff view in the Harness Changes panel of the claude-api skill's eval report for a Claude app. It is a unified diff covering the harness files that were edited for a variant, and it is cut against the user's real source paths. Each non-baseline variant directory (`v1`, `v2`, ...) should contain one. A variant missing `change.patch` gets no diff view in that panel.